**Q: How do the Databricks connectors authenticate? We use both the Claude website and the desktop app.**

For Claude.ai and Claude Desktop, authentication with the Databricks connectors is handled via OAuth, so both apps you use rely on the same method. The Databricks connectors are the links that let Claude use Unity Catalog functions, AI Search indexes, and Genie in your Databricks workspace.

The account used for sign-in matters. When you sign in with your own Databricks account, Claude can only access data and execute functions that the account has permission to use in Unity Catalog. Technical details of the connectors are in Databricks's MCP Server Documentation.